**`authentication service unavailable` from the tunnel client. MCP tunnel, Claude Enterprise. It mentions authentication, so do I rotate the connect token?**

No. A new token doesn't help with this message, despite the wording. Wait for the tunnel client to retry. The same advice covers `HTTP 503 Service Unavailable` in the tunnel client's log: leave the token alone and let the retry happen.

Replacing the connect token is the fix for a different log line, `HTTP 401 Unauthorized`, where you first check the token's status on the tunnel's page in claude.ai. Read the exact message before you touch any credential.